**Worked example: triaging a backlog of three AI ideas**

Suppose a lawyer hands a three-item backlog to the use-case-triage skill, part of the ai-governance-legal plugin in Anthropic's claude-for-legal repository. Several use cases at once, whether a list, a backlog or a product roadmap, count as batch triage. Claude runs through each item and outputs a summary table first, following this template:

```
| # | Use case | Classification | Key condition / blocker |
|---|---|---|---|
| 1 | [use case] | 🟢 Approved | — |
| 2 | [use case] | 🟡 Conditional | Impact assessment required |
| 3 | [use case] | 🔴 Not approved | Automated adverse decision — red line |
```

With results like these, rows 2 and 3 are then expanded, since neither is a clean approval.

Say row 2 is an employee evaluation tool that the requester describes as an internal pilot on real employee data. Three rules of the skill apply. If the requester implies that internal scope lowers the risk, Claude flags that internal AI affecting employees (screening, monitoring, evaluation) is often higher-risk than customer-facing AI. Calling it a pilot brings no exemption, because it touches real employee data: the same classification applies, and since this row's conditions include an impact assessment, the pilot should have one too. Employee data is also personal data, so Claude flags that a PIA (privacy impact assessment) is likely required alongside the AI impact assessment and points to `/privacy-legal:pia-generation [use case]`, if that plugin is installed, to run it in parallel.

Claude closes with the next-steps decision tree from the `## Outputs` section of the CLAUDE.md profile, tailored to these results. Its five default branches (draft the X, escalate, get more facts, watch and wait, something else) are a starting point, and the lawyer picks.